Applying the setup file again restores the default key of a Google Cloud Storage bucket used as customer-owned storage for Enterprise Frontier Safeguards (EFS, beta on Claude Platform). Run the apply from the same folder with the same values, and check that the plan destroys nothing. Then send the Admin API attach request again. Objects written under the other key stay encrypted with it, so keep that key enabled.